A sudden drop in cache reads on the Claude API, frequently all the way to zero, signals a broken prompt prefix without identifying the changed byte. The reason is that a read is possible only at a breakpoint written by an earlier request, so token counts in `usage` cannot point between those positions. To find the precise spot, compare consecutive request bodies with a payload diff, or opt in to cache diagnostics where it is available.